An `output_tokens_per_minute` limit of 800000 that matches its `org_limit` of 800000 can sit in the same Claude workspace entry as a `requests_per_minute` limit of 1000 against an `org_limit` of 4000. The first is labeled `organization` because it is inherited, and inherited limits always have `value` equal to `org_limit`. The second is labeled `workspace` because it is a stored override. The label lives in `source.type`, and entries mix the two kinds when the Rate Limits API (Admin API) workspace list is requested with `include_inherited=true`.